An investment committee secretary returns a draft because its discussion of what could go wrong is a single vague paragraph. The analyst wants to know how many dangers to list, how to group them and how much to write on each.

The Investment Risks part of the initiating-coverage report template, in the equity-research plugin of Anthropic's anthropics/financial-services repository, uses two groups. It calls for 3-5 company-specific risks, with the example titles Customer Concentration and Execution Risk on Product Roadmap. It also calls for 2-4 industry/market risks, with the example titles Regulatory Uncertainty and Intense Competition. Each risk has a title and is described in 2-3 sentences. The format shown for the first company risk is the fullest:

```
**[Risk 1]: [Title - e.g., "Customer Concentration"]**
[Description of risk, quantification if possible, mitigating factors. 2-3 sentences.]
```